Hana works in central IT at a holding company and uses one API key, created for the parent organization, to review security results across its subsidiaries' Claude organizations. For one subsidiary she sees who signed off on each control but none of their notes. Ten retries change nothing.

In the Compliance API's security posture response (`GET /v1/compliance/organizations/{organization_id}/security_posture`), `comments_status` reads `requires_organization_key`. The key was not created in that organization, so no comment is read and every attestation's `comment` is null. The `attested_by` field is returned as it is to a key created in the organization.

Retrying does not help, because only a key created in the organization can read its comments. Hana needs such a key from the subsidiary. It may still bring no notes, because this value does not say whether the endpoint returns comments for that organization.